**A terminal full of angle brackets**

Kofi works behind his company's load balancer. One afternoon Claude Code printed an error followed by a whole web page's markup. His neighbor hit the same problem and saw only the words `Too Many Requests`.

Both got Claude Code's `Request rejected (429)` error, which means a provider, gateway, or proxy is limiting requests. Here, a device between Claude Code and the API answered with its own HTML 429 page. When a proxy, load balancer, or gateway does that, the text after the `·` in the error is that page's title, when it has one.

The difference between the two screens is the version. Before v2.1.281, Claude Code printed the whole page's markup after the `·`. Kofi is on an older release, and v2.1.281 or later would show him the title.